**Look into: the two-run rule and its exceptions**

In the Compliance API's Security posture daily check, a Look into verdict normally needs confirmation. Act only if the next run that actually reads the organization gives the same verdict. Runs in which the organization was not read are ignored: they are not the second sighting, and they do not reset the wait. Row 6 of the decision table (a `completed` attestation created after your first run, over a failing check) is acted on immediately. Rows 10 and 11, where your store lacks an activity, follow the placeholder rules.